Does the choice of beta header change what you see when listing the documents in a Claude Managed Agents memory store? It does not. With `agent-memory-2026-07-22` or with `managed-agents-2026-04-01`, ordering is stable and set by the server, and `path_prefix` and `depth` have an identical effect. The two headers must not travel together on the request, and Amazon Bedrock should not receive `agent-memory-2026-07-22`. The endpoint with this behavior, part of the memory stores beta, is:

```
GET /v1/memory_stores/{memory_store_id}/memories
```